**The federation rule's service account**

The service account attached to a federation rule determines what the Tunnels API allows, because authorization is checked against that account's workspace memberships. For an MCP tunnel (research preview on Claude Platform) that uses programmatic access in a workspace other than the organization's default, add the service account to that workspace. Also pass the workspace ID at deploy time, using `api.wif.workspaceId` for Helm or `ANTHROPIC_WORKSPACE_ID` for Docker Compose.